The Explanatory Output Style plugin replaces the deprecated "Explanatory" output style setting in Claude Code. Users previously selected that style with this configuration:

```json
{
  "outputStyle": "Explanatory"
}
```

According to the plugin's README in Anthropic's `anthropics/claude-plugins-official` repository, installing the plugin instead achieves the same behavior. The README also warns that the plugin's additional instructions and output carry a token cost.